The hardest messages to a Claude-based piano-tuning scheduler ramble: two instruments, three possible dates, a change of mind halfway through. Its developer wants that difficulty in the test set, and tidy invented messages lose it.

If such messages contain PII that can't sit in a repo, or a retention policy will force their deletion, each one can still seed a case for the app's eval (its set of inputs, runner and grader). The method is to rewrite the real input as a synthetic one. Identifying content gets replaced, while the shape and difficulty are preserved. For the scheduler, a rewrite swaps any names and addresses but keeps both instruments, the competing dates and the reversal.

One step comes before the rewrites enter the eval: the app's owner is shown them. Whoever produced the rewrites presents them for review first.